**Legal research access for the `employment-legal` plugin**

Skills in the `employment-legal` plugin, part of Anthropic's anthropics/claude-for-legal repository, intentionally store no substantive legal rules. Examples of what is left out include salary thresholds, restrictive-covenant enforceability, final-pay timing, release consideration periods and country-specific employment frameworks. Every jurisdiction-specific rule is instead researched and cited at the time of review. The session therefore needs access to the research tools the team relies on, such as web search, internal legal research integrations or team reference materials.